# Decision guide: standard client or Mantle client for Claude in Amazon Bedrock

Two kinds of SDK client can reach Claude on Amazon Bedrock's `bedrock-mantle` endpoint. Your authentication method decides which ones you can use.

**If you authenticate with a Bedrock bearer token,** the standard client is an option. Set its base URL to `https://bedrock-mantle.{region}.api.aws/anthropic` and put the token in the API key option.

**If you sign requests with SigV4,** the AWS signing scheme, the standard client is ruled out, because that route supports bearer tokens only. The SDK requires the Mantle client, the one built for this endpoint.

| Language | Standard client | Base URL option | Key option | Needed for SigV4 |
| --- | --- | --- | --- | --- |
| Python | `Anthropic` | `base_url` | `api_key` | `AnthropicBedrockMantle` |
| TypeScript | `Anthropic` | `baseURL` | `apiKey` | `AnthropicBedrockMantle` |
| C# | `AnthropicClient` | `BaseUrl` | `ApiKey` | `AnthropicBedrockMantleClient` |
| Go | `anthropic.NewClient()` | `option.WithBaseURL()` | `option.WithAPIKey()` | `bedrock.NewMantleClient()` |
| Java | `AnthropicOkHttpClient.builder()` | `.baseUrl()` | `.apiKey()` | `BedrockMantleBackend` |
| PHP | `Anthropic\Client` | `baseUrl` | `apiKey` | `MantleClient` |
| Ruby | `Anthropic::Client` | `base_url` | `api_key` | `Anthropic::BedrockMantleClient` |
| Rust | `Client::builder()` | `.base_url()` | `.api_key()` | `bedrock_mantle::Client` |

Consider a Go service in `us-east-1` that holds a bearer token. It can call `anthropic.NewClient()` with `option.WithBaseURL()` set to `https://bedrock-mantle.us-east-1.api.aws/anthropic` and the token in `option.WithAPIKey()`. Should that service later move to SigV4, it has to change to `bedrock.NewMantleClient()`.

The base URL ends at `/anthropic`, whereas the full Messages endpoint is `https://bedrock-mantle.{region}.api.aws/anthropic/v1/messages`.